**One model change, several rounds of follow-up**

Changing a single agent's model can turn into a series of edits. Agent C gets the new model. Agent B lists C, so B is updated to reference C's new version. B is now at a new version as well, which leaves B's scheduled deployment, the code that pins B's version, and agent A, which lists B, all on B's older version. The cause is agent versioning in Claude Managed Agents (beta): pins, scheduled deployments, and listing agents keep the old version until you move them.